The Usage and Cost Analytics API has two routes on Claude Platform on AWS, each paired with its own AWS IAM action in the `aws-external-anthropic` namespace:

```text
GET /v1/organizations/analytics/usage   ListAccountUsage
GET /v1/organizations/analytics/cost    ListAccountCost
```

CloudTrail records both as Data events. In this they differ from the workspace, external key and telemetry destination routes, which also live under `/v1/organizations` but are logged as Management events.